**A guessed URL that did not match**

Ravi, an identity engineer, was scripting part of his Claude Platform organization's setup in Rust with raw HTTP calls, and he guessed a nested URL with a slash in the wrong place. He wants typed methods instead. The entries that he manages are federation issuers, and the Anthropic Rust SDK offers them through the beta resource `client.beta().organization().federation().issuers()`. The method chain is nested, but the path is `/v1/organizations/federation_issuers`, with an underscore.

On that path, `create(IssuerCreateParams)` is a POST and `list(IssuerListParams)` is a GET. On `/v1/organizations/federation_issuers/{federation_issuer_id}`, `retrieve(IssuerRetrieveParams)` is a GET and `update(IssuerUpdateParams)` is a POST. `archive(IssuerArchiveParams)` sends `POST /v1/organizations/federation_issuers/{federation_issuer_id}/archive`. Awaiting `list` returns a page, `Page<BetaFederationIssuer>`, and the other four return `BetaFederationIssuer`. No delete method exists for issuers.

```rust
// params is an IssuerCreateParams; awaiting yields BetaFederationIssuer
client.beta().organization().federation().issuers().create(params).await
```